`aws-external-anthropic:GetModel` permits `GET /v1/models/{id}`, the request for one model by its ID on Claude Platform on AWS. It does not reach the collection route `GET /v1/models`, which AWS IAM guards with a separate action named `ListModels`. Each action also authorizes requests to its route that carry the `anthropic-beta` header. In CloudTrail, `GetModel` and `ListModels` are both classified as Data events.